`/commercial-legal:escalation-flagger` is a skill in Anthropic's claude-for-legal repository that routes a contract issue to an approver and drafts the message requesting a decision, which it calls the ask. Its standard for that draft is self-sufficiency. The approver should be able to decide from the message alone, with no "let me pull up the contract" before answering.